# How to run a short tool loop to completion in Python

These steps follow `run_task()` from the Claude Cookbook's latency optimization guide (November 2, 2026), a Claude API loop for tasks that consist of a few lookups and a recorded answer. `desk_agent` is the notebook's example agent module, and `m` is the model's reply.

1. **Store the reply whole.** Append `{"role": "assistant", "content": m.content}` to the history, keeping any thinking blocks.
2. **Check for the finish.** If one of the reply's `tool_use` blocks names a terminal tool, which records the answer, stop.
3. **Remind once.** When a reply calls no tool, send one reminder. If another reply also calls no tool, end the task with nothing recorded.

```python
uses = [b for b in m.content if b.type == "tool_use"]
recorder = next((b for b in uses if desk_agent.is_terminal(b.name)), None)
if recorder or (nudged and not uses):
    break
if not uses:
    nudged = True
    reminder = {"type": "text", "text": desk_agent.NUDGE_MESSAGE}
    history.append({"role": "user", "content": [reminder]})
    continue
```

4. **Run the turn's tools together.** Map the calls over `ThreadPoolExecutor(max_workers=8)` so the lookups overlap.
5. **Answer in one message.** Build a `tool_result` block per call, each with its `tool_use_id`, keep them in call order, and append them as a single user message.

The loop has no compaction, subagents or programmatic tool calling, and each omission reflects the example workload. Background compaction had nothing to do because a task was one short conversation that never reached a compaction threshold. Subagents suit independent pieces of work, whereas these tasks were lookups in sequence. Programmatic tool calling was ruled out because tasks made few calls and the results were small. An agent with long conversations or separable work should weigh those levers again.